Moving a self-hosted Claude Managed Agents worker (beta) from always-on polling to webhook triggering adds one value to the host's configuration. The environment ID and environment key are still required, as `ANTHROPIC_ENVIRONMENT_ID` and `ANTHROPIC_ENVIRONMENT_KEY`. The handler now also receives payloads from outside and has to verify them, which takes the webhook signing key, a value of the form `whsec_...`. Set it on the handler host with `export ANTHROPIC_WEBHOOK_SIGNING_KEY="whsec_..."`.